Half of a game studio's programmers work in VSCode and the other half prefer JetBrains editors. Their tools lead wants one AI coding assistant that suits both groups and connects to the rest of their toolchain.

Zencoder set out to build for this kind of mix. Anthropic's case study explains that Zencoder decided to create an enterprise AI coding solution combining its user experience across multiple IDEs (integrated development environments), specifically VSCode and the JetBrains suite, with Claude's agentic core. With the Claude Agent SDK, Zencoder brought together its user experience, its 100+ integrations, Claude's agentic core and Opus 4.1 inference capabilities in a single platform. Founder Andrew Filev stated the aim this way: "Our goal is to provide enterprise teams with the most capable AI and cost-effective agents for complex repositories."